# Design Note: Three Secret States in an Inference Hooks Server

An AI security server, the HTTPS service Anthropic calls under Inference hooks (Claude Enterprise only), can model its signing secret as three states.

**No secret yet.** This applies only to an organization that enabled Inference hooks before a secret was required. Its requests stay unsigned until the administrator generates one. Accept them until the administrator confirms the secret exists, then stop.

**One secret.** This is the normal state. Enabling the feature now requires a secret, and setup creates it before the first connection test, so that test is signed too. Reject anything unsigned.

**Two secrets.** Rotation takes effect at once, but requests signed with the old secret can arrive for about a minute more, along with those in flight. Accept both during the switchover.

This Python function checks a payload against every active secret:

```python
import base64, hashlib, hmac

def matches(secrets, message_id, timestamp, signatures, body):
    payload = f"{message_id}.{timestamp}.".encode() + body
    for secret in secrets:
        try:
            key = base64.b64decode(secret.removeprefix("whsec_"), validate=True)
        except ValueError:
            continue  # misconfigured: never accepts, never crashes
        if not key:
            continue  # an empty key is forgeable
        expected = b"v1," + base64.b64encode(
            hmac.new(key, payload, hashlib.sha256).digest()
        )
        if any(hmac.compare_digest(expected, c.encode())
               for c in signatures.split()):
            return True
    return False
```

`message_id`, `timestamp` and `signatures` are the values of `webhook-id`, `webhook-timestamp` and `webhook-signature`, and `body` is the raw bytes. The caller still checks timestamp freshness.

A broken secret must not be mistaken for the first state. If the value fails base64 decoding, or decodes to nothing, it contributes no match and the check fails closed. An empty key is dangerous because anyone could compute a valid signature with it.